**Q: How far ahead of a deadline does the regulatory-legal plugin remind gap owners?**

That depends on the entry's `gap_type`. In Anthropic's claude-for-legal repository, the gap-surfacer skill runs its reminder logic during the status report and the scheduled agent, for gaps with status "open" or "in-progress". Under that logic, `partial`, `full`, `new-policy` and `none` gaps get a previewed Slack reminder when due within 30 days. A `comment-decision` item, meaning a pending choice about filing a comment on a rulemaking, gets one when the comment deadline is within 21 days, tighter because the drafting window is shorter. In both cases two more conditions apply: no reminder was sent in the last 7 days, and the user confirms the send after seeing the preview.